**curl command to upload a new skill version to api.anthropic.com?**

Post form data to the Claude API's Create Skill Version endpoint:

```bash
curl https://api.anthropic.com/v1/skills/$SKILL_ID/versions \
    -H 'Content-Type: multipart/form-data' \
    -H 'anthropic-version: 2026-10-21' \
    -H "Authorization: Bearer $ANTHROPIC_API_KEY" \
    -F 'files[]=@/path/to/file'
```

Set `SKILL_ID` to the ID of the existing skill and `ANTHROPIC_API_KEY` to your API key, which travels as a bearer token in the `Authorization` header. The `-F` option attaches a file under `files[]`, the array of files for the new version. All uploaded files must be in the same top-level directory, and that directory needs a SKILL.md file at its root. A successful call returns status 200 and a `SkillVersion` object.